Creating invite links for a Zoom webinar is a write operation, while fetching its token or its tracking sources is a read. The Zoom plugin's granular-scopes reference, stored in Anthropic's knowledge-work-plugins repository, reflects that split in the OAuth scope names, and it gives `:admin` and `:master` forms for all three endpoints. Invite links use `webinar:write:invite_links`, the token uses `webinar:read:token`, and tracking sources use `webinar:read:list_tracking_sources`.